Clicking through a guided flow and sending API requests are both valid ways to create the Anthropic resources for GitHub Actions Workload Identity Federation, and the issuer and rule values are identical either way. For API requests, send those values to the Admin API. The guided flow covers three steps: issuer registration, service account creation and federation rule creation. It is the Claude Console wizard, found at `platform.claude.com/keys/workload-identity` (the Workload identity page) by choosing **Connect workload** and then the **GitHub Actions** tile.